Forty bankers each need their own gateway key in the Claude Office add-in, some also need a region, and the deployment lead doesn't want to run commands one at a time.

The `update-user-attrs` command of the `claude-for-msft-365-install` plugin has a bulk path for these extension attributes. He prepares `users.csv`, where the first column is the UPN and the remaining headers are attribute keys. An empty cell skips that attribute for that user:

```
upn,gateway_token,gcp_region
alice@acme.com,sk-live-aaa,
bob@acme.com,sk-live-bbb,europe-west4
carol@acme.com,,europe-west4
```

A script next to the file then sends one Microsoft Graph PATCH per user and non-empty key. On macOS or Linux it is `apply.sh`, run with `bash apply.sh`, because its `read -a` array syntax is bash-only and breaks if pasted into zsh. On Windows it is `apply.ps1`, which reads the header with `Import-Csv` and runs as `.\apply.ps1` in PowerShell.